**Q: Are all refusals free on the Claude API, or is there fine print?**

A: There is one condition: Claude must not have generated any output. On June 2, 2026, Anthropic stopped billing Claude API requests that returned `stop_reason: "refusal"` without Claude having produced any output. The `stop_reason` field reports why a response ended, and `"refusal"` marks a declined request.

The change covered only refusals with no generated output, so it should not be read as a waiver for a request refused after output had begun. The distinction matters on Claude Fable 5, launched June 9, 2026, whose safety classifiers ran both on requests and during response generation. For that model as well, a request refused before any output was not billed.